Priya runs operations for an online furniture shop whose order records live in an Elastic Cloud Serverless project. She wants to ask questions of that data in ordinary sentences, the way she would ask a colleague, and get answers back.

The Claude marketplace lists a plugin named Elastic Cloud Serverless that addresses this. Its listing says that it connects Claude to a user's Elastic Cloud Serverless project so that the user can search and analyze their data using natural language. The tagline on the listing reads "Search, Observe, and Protect your Elasticsearch Data."

To begin, Priya opens the plugin's page in the Claude marketplace and selects "Add to Claude," which opens in a new tab. The aim is a connection between Claude and her own project, so that her questions concern the shop's actual records.